A property-management app emails landlords "your maintenance digest is ready" as soon as the morning Claude Managed Agents job reports success. Landlords open the link and find nothing written yet.

The webhook `deployment_run.succeeded` means only that the scheduled run created its session, not that the agent's work is done. To follow the work, fetch the deployment run identified by `data.deployment_run_id`, read its `session_id`, and then subscribe to the session events. The email belongs later, after the session has produced the digest.

Its counterpart, `deployment_run.failed`, means that the scheduled run did not create a session, so there is no session to inspect. Fetch the deployment run and read `error.type` and `error.message` to learn what went wrong. Both events fire for scheduled runs only, not for manual ones.